**Q: When I hit my claude.ai usage limit I leave Claude Code waiting. Can a hook tell me whether the task picked up again?**

Yes, with two `Notification` types that require Claude Code v2.1.234 or later. `quota_auto_resume_fired` fires when Claude Code continues the paused task. That happens at the reset, or sooner if something you do in Claude Code during the wait makes usage available again, such as adding usage credits, upgrading your plan, or switching models (a model-setting exception applies).

`quota_auto_resume_stale` fires when the limit reset while your computer slept for more than about 30 minutes. Claude Code then waits for you to press `Enter` rather than continuing. After a shorter sleep it continues and fires `quota_auto_resume_fired`.